Claude Haiku 5.5, like other Claude 4 and later models, has a more concise and direct communication style, and it needs explicit direction. Prompts written for Claude Haiku 3.5 or Claude Haiku 3 come from before that change. Reviewing those prompts is one of the steps in migrating Messages API code from either retired model to Claude Haiku 5.5, and the Claude Haiku 5.5 prompting guidance and the general prompting best practices are the references to check them against.